A product owner asks Claude, working on a Mac, to confirm that its edit to a Windows admin script in the claude-for-msft-365-install plugin works, so that she can tell the Windows admins it is ready.

The plugin's `verify` skill tells Claude never to claim that the `.ps1` PowerShell scripts work without running them on Windows. Its reason is that macOS has no PowerShell, so a `.ps1` change verified only on macOS is unverified.

What the skill requires is a run on a real Windows host against Windows PowerShell 5.1. That run always includes a parse check, a test that PowerShell can read the file at all, before any behavioural checks. Parsing comes first because a file can be perfectly fine on macOS and still fail to parse outright on Windows.